**Step 7 (Loop) of tres-invoice-bill-matching**

Step 7, named Loop, is the final step of the `tres-invoice-bill-matching` skill in the TRES Finance plugin for Claude Code. This skill matches blockchain transactions in the TRES ledger to invoices or bills in a connected ERP accounting system. At Step 7 the skill tells Claude to ask "Match another transaction or invoice/bill? (y/n)". A yes restarts the workflow from Step 2, skipping the Step 1 ERP connection check and keeping the ERP cached from the session. A no ends the work with "Done. Closed {n} item(s) this session."